New hires at Tomasz's logistics firm keep posting questions in the dispatch channel without addressing anyone. They don't know that they could type @Claude, so Tomasz follows behind them and adds the mention himself.

He can stop doing that by using the proactivity controls in Claude Tag. Claude reads a channel continuously, so it can recognize a message that asks something it can answer or that describes work it can pick up. Proactivity controls let Claude reply to such messages without anyone @-mentioning it.

Turning on automatic replies, through the channel's Respond automatically setting, doesn't mean that Claude answers every post. While automatic replies are on for the channel, Claude weighs each message and decides whether to jump in. Tomasz can also steer that decision by telling Claude in the channel which messages deserve a reply and which it should stay out of.